**Q: How much more often were Copy.ai customers publishing?**

Copy.ai co-founder Chris Lu described a move from monthly to daily publishing. "We're seeing customers go from publishing one blog post a month to a blog post a day," he said in Anthropic's case study on the company. Lu called this "a massive difference in terms of content output and potential marketing impact." The statement is his observation of what Copy.ai was seeing among customers at the time. Copy.ai is a go-to-market AI platform that uses Claude to help marketing teams generate content, including blog posts.